Two pieces go into preparing a Claude Managed Agents agent for phased background work across many agents. One is wording: the system prompt includes a line telling the agent under which circumstances to begin a run. The other is a setting on the agent itself:

```
multiagent: {type: "multiagent_20261001", workflows: {type: "enabled"}}
```

Together these set up dynamic workflows, which suit jobs such as working through hundreds of documents or many sources.